**Q: I lead the team and don't want to open a dozen notes. Does the Claude Security plugin give one overview of a fix run?**

Open `PATCHES.md` in `<report dir>/patches/`. It is a one-page index with four parts.

It lists the patches written, each noted as verified by a panel of agents. A coverage caveat is flagged on a patch when `untested` is true, meaning no test in the project's own suite exercises the patched code.

It lists the units (selected findings) with no patch, stating after how many attempts, or that the finding was not confirmed, and why.

The index also shows the attack paths the reviewers set aside and gives the apply instructions.